**I thought anything our bootstrap server sends takes effect immediately. Why do users have to approve our Bedrock SSO settings in Claude Desktop on 3P?**

Some keys are consent-required, including `inferenceBedrockBaseUrl`, `inferenceBedrockSsoStartUrl`, `inferenceBedrockSsoRegion` and `inferenceBedrockSsoAccountId`. When a bootstrap server delivers a value for one of them, it applies only after the user approves it. The exception is when machine-scoped device management set that server's address. The `trustBootstrapDelivery` key overrides this default behavior.

Approval concerns bootstrap delivery only. The same values need no approval when you set them in an MDM profile, the local configuration file or the Enterprise Admin Console.